**Mandatory stoppage fields in a claude-for-manufacturing downtime record?**

Eight fields describing the stoppage are required: `contract_version` (an integer), `site`, `asset_id` (normalized), `asset_id_verbatim` (as the source system wrote it, paired with `asset_id`), `started_at`, `production_day`, `source_system` and `source_ref`. The `started_at` value must be a timestamp with a zone, because naive timestamps are not allowed. The `production_day` value is the date the stoppage belongs to per the cross-midnight rule. The worked example in the downtime record contract fills them like this:

```yaml
contract_version: 3
site: Fairview
asset_id: HAAS-VF4-02
asset_id_verbatim: "Haas VF4 #2"
started_at: 2026-09-08T09:12:00-04:00
production_day: 2026-09-08
source_system: breakdown_diagnosis
source_ref: "diagnosis/2026-09-08/HAAS-VF4-02"
```

The record passes from the `breakdown-diagnosis` skill to `daily-production-report`.